**No summary to write before asking for review**

A coding executor model on the Claude API does not package its progress into arguments when it wants guidance. The task it was given, the tool calls it made and the results it saw are all forwarded to a stronger reviewer model automatically, so the call is empty: `advisor()`. Anthropic's suggested timing block for coding tasks explains this to the executor at the outset, stating that the beta advisor tool (`advisor_20260301`) "takes NO parameters".